**How does the deployment authenticate to our registry for the MCP tunnel images we built? Also, one new install has no config files yet.**

On Helm, name a pull Secret under `imagePullSecrets` and create that Secret before you deploy the Claude Enterprise MCP tunnel. Render the chart and confirm that the images show your digests. On Docker Compose, sign in to your registry on every host that runs the stack.

For the install whose own files don't exist yet (`values.yaml` on Helm, `docker-compose.yaml` and `.env` on Docker Compose), there's nothing to edit at this point. Write down the repository and digest of each image that you built for the forward proxy, and skip the rest of the pinning step.